**One of our customers' user profiles just turned `restricted`. I assume we have to cut off their access immediately?**

Check the end date first. If the restriction has one, you don't need to stop serving that end customer. Such a restriction might cover only some models.

On Claude Platform, `enforcement_status` is `restricted` when Anthropic has at least one enforcement action open on the user profile and none of those actions is a ban. To see whether the restriction has an end date, read `expires_at` on its entry in `enforcement_actions`. That field says when the action ends by itself, and it is `null` when there is no end date.

Until the restriction ends, Anthropic can still refuse requests that carry the profile's ID, though some might succeed.